**Where does an MCP server advertise that it supports tasks? I want my client to be able to check.**

Look in the server's response to `server/discover`. Under SEP-2663 (created 2026-04-27), a server that supports the Tasks extension lists it under `capabilities.extensions` in the result, alongside its other response parameters:

```json
{
  "result": {
    "capabilities": {
      "extensions": {
        "io.modelcontextprotocol/tasks": {}
      }
    }
  }
}
```

The value is an empty object because the extension defines no settings. Tasks are the mechanism by which a server hands back a handle for polling in place of a final result. Since SEP-2663 is a historical record of the accepted design, the current MCP specification has the final say.